**Q: Why does the Cookbook knowledge graph notebook define two model constants? I'd have used one model for everything.**

The stages have different demands, so "Knowledge graph construction with Claude" (Claude Cookbook, published March 23, 2026) splits them between Haiku and Sonnet:

```python
EXTRACTION_MODEL = "claude-haiku-5-5"
SYNTHESIS_MODEL = "claude-sonnet-5-5"
```

`claude-haiku-5-5` does extraction, pulling entities and relations out of each document. That work is high-volume and constrained by a schema, so speed and cost matter more than nuance. `claude-sonnet-5-5` does entity resolution (deciding which names refer to the same real-world thing) and summarization. In those steps the model has to weigh conflicting evidence across documents, which is why the guide assigns them to Sonnet.